**Anthropic Java SDK 2.7.0**

Anthropic Java SDK 2.7.0 was published on 2025-09-10 with three features. The client gained support for Bedrock authorization using API keys. On the API side, the release added support for the `web_fetch_20250910` tool, whose date suffix matches the release day, and support for Documents in tool results.